**GetVideoPipe and subscribe in the Zoom Video SDK for Windows**

`GetVideoPipe()` is called on a user object in the Zoom Video SDK for Windows and returns an `IZoomVideoSDKRawDataPipe*`. Calling `subscribe` on that pipe, with a resolution and a delegate, subscribes the app to the user's raw video. The Zoom plugin for Claude shows this pattern for the VSDK_getRawVideo sample, using 720P and a `videoCapture` object that implements `IZoomVideoSDKRawDataPipeDelegate`.

```cpp
IZoomVideoSDKRawDataPipe* pipe = user->GetVideoPipe();
pipe->subscribe(ZoomVideoSDKResolution_720P, videoCapture);
```